Dependency bumps keep breaking the build of a veterinary clinic's booking software, so its developer sends every repair to Claude Opus 5.5 at `high` effort and lets the test suite show which ones fail. Effort is the per-request Claude API setting that trades cost for intelligence, and a cheap first pass fits this setup better.

Anthropic compared four policies, task by task, from its Opus 5.5 runs on a subset of the SWE-bench Pro coding benchmark:

| Policy | Solved | Cost (USD) |
| --- | --- | --- |
| `low`, failures re-run at `high` | 96.4%–97.5% | about $0.17 |
| `medium`, failures re-run at `high` | 96.0%–97.1% | about $0.24 |
| Everything at `high` | 94.8%–95.8% | $0.29 |
| `high`, failures re-run at `high` | 96.9% | $0.31 |

Starting at `low` was cheapest. She should run `low` first, resend only the failures at `high`, and confirm the result on her own repairs, because the benchmark is public.